**Finding your next step after running the Claude Code installer**

If the `claude` command doesn't run after installation and the Claude Code installer's output is still available, it tells you what to do. A message that the install folder is missing from PATH (`Native installation exists but C:\Users\you\.local\bin is not in your PATH.` on Windows, `Native installation exists but ~/.local/bin is not in your PATH.` on macOS and Linux) comes with a printed fix to apply; look for `Setup notes:`. When the installer changed PATH itself, only the action on the `Next:` line remains, for example opening a new terminal, and the output shows `Added to PATH`.